**How can I check from the command line that the IAM identity provider for Claude Tag was created correctly?**

Use the AWS CLI to read the OpenID Connect (OIDC) provider, passing its ARN:

```
aws iam get-open-id-connect-provider --open-id-connect-provider-arn <provider ARN>
```

Check two fields in the output. `Url` should be `identity.anthropic.com/agents`. The missing `https://` is normal, since AWS stores the URL without it. `ClientIDList` should contain `sts.amazonaws.com`, the audience of Claude Tag's tokens.

Look closely at the path in `Url`. A provider with the bare hostname, or with any path other than `/agents`, makes every Claude Tag sign-in to the role fail with an invalid-token or provider error from AWS.